**Worked example: keeping or deleting an Argo CD Application after an MCP tunnel compromise**

Priya manages a Claude Enterprise MCP tunnel stack through Argo CD, which follows the Helm instructions wherever it has none of its own. The Owner has archived the compromised tunnel. Priya turned off automated sync before she stopped the stack.

Her first choice concerns the Application. An Application that won't be reused has to be deleted, because automated sync brings the Deployment back. Helm values from a tunnel whose banner said "This is a beta tunnel" are never reused. Priya's tunnel had no such banner, so she keeps her values and her Application.

After deleting the install's Secrets, she sees that pods from a failed setup Job remain. She removes the Job and its related objects:

```bash
kubectl delete job,sa,role,rolebinding,netpol -n mcp-tunnel \
  --field-selector metadata.name=mcp-tunnel-setup
```

One object stays. She opens it with `kubectl edit` and removes the `argocd.argoproj.io/hook-finalizer` finalizer.

The Owner then creates the new tunnel. Before installing, Priya edits the values in the Application itself:

1. She replaces `tunnel.id` and `tunnel.domain` with the new tunnel's ID and domain.
2. She points `tunnel.connectTokenSecret` at the Secret that holds the new connect token.
3. She writes down the current `setup.skip` value and then sets `setup.skip: false`.

The Application's name stays the same. Reusing it is safe because its stack is stopped. Once the first sync succeeds, she puts `setup.skip` back to the value that she recorded and restores automated sync.